**What do I need to pip install before running the Claude Agent SDK for Python's e2e tests?**

Install the project's development dependencies with this command:

```bash
pip install -e ".[dev]"
```

That is the dependency step that the `e2e-tests/` README of the anthropics/claude-agent-sdk-python repository gives for its end-to-end tests, which are the tests that run against the actual Claude API. The other requirement is a valid Anthropic API key, exported as `ANTHROPIC_API_KEY`, because the tests fail when that variable is not set. With the dependencies installed and the key exported, `python -m pytest e2e-tests/ -v` runs the suite.